`pinterest-ads-campaign-audit` is a skill in the Pinterest Ads Optimizer - Automations.app plugin, found in the Claude marketplace on claude.com. Per the listing, it audits Pinterest Ads performance at two levels, the campaign and the ad group, and it measures that performance against the business objective. It is one of 12 skills in the plugin, each of them read-only.